Halving an agent's bill without losing a single eval case is what one change achieved in the saved run of "Cost Optimization on the Claude API," a Claude Cookbook notebook dated August 9, 2026. The insurance-claims agent kept the same model, Opus, and the same high effort level, yet spending dropped from $2,906 per 10,000 tasks to $1,498 in one trial and $1,512 in another, with 10/10 claims correct both times. The change was turning on prompt caching, which reuses already processed tokens across turns.